After a merger, a systems administrator looks after several separate Slack spaces and needs to see which of them are connected to Claude. List Slack Workspaces, in Anthropic's beta Organization API, returns the workspaces that the organization owns and that are set up for Claude Tag, ordered newest first by `created_at`:

```
GET /v1/organizations/claude_tag/slack_workspaces
```

To check just one, she passes `slack_workspace_id` with the workspace's Slack identifier. The `data` field then holds that workspace, or comes back empty if it has not been set up. Enterprise Grid behaves differently. When a workspace belongs to a Slack Enterprise Grid that the organization has connected, the response is 404 until the workspace is set up.